A department head trimming an overlong plan is tempted to cut the parts explaining why the three versions of a lesson were designed as they were. For plans made with Anthropic's `k12-lesson-differentiation` skill, those parts are protected by check O4, rationale notes. The teacher plan must contain sections titled `Why this works (1)` and `Why this works (2)`. Each one names a specific tier design choice and gives a stated reason for it. A generic statement such as "scaffolds help learners" fails the check. Because both sections are required, the skill does not allow dropping them to meet page caps. When the plan runs long, Claude is told to tighten other content instead.